An old Claude Code installation can launch on a cloud provider or gateway even when managed settings contain `"allowedProviders": ["anthropic"]`, because only v2.1.285 and later honor that key. The remedy for a HIPAA-ready Claude Enterprise organization depends on the installed version. Anything earlier than v2.1.163 needs an update, since neither key described here has an effect on it. Installations from v2.1.163 through v2.1.284 can be stopped at launch with a version floor placed in those same managed settings: `requiredMinimumVersion` with the value `"2.1.285"`.